**I can't find Managed Agents under Microsoft Foundry for file uploads. Am I overlooking it?**

*I see the Messages API mentioned for Foundry but nothing else, and I'm second-guessing myself.*

You read it correctly. For Microsoft Foundry (hosted on Anthropic), Files API availability has exactly one entry: the Messages API, with the status Available for all models. Managed Agents does not appear for that platform.

On Foundry, then, the supported way to use an uploaded file is to refer to its `file_id` in a `document`, `image` or `container_upload` block of a Messages request. The platforms that list the Files API for Managed Agents as well are the Claude API, Claude Platform on AWS, and Claude Models on Google Cloud (Anthropic managed).